Backtests, projections and targets generally cannot be advertised to mass audiences. Where an adviser does use them, three things are all required: information on risks and limitations, enough information for the criteria and assumptions to be understood, and policies ensuring relevance to the financial situation and objectives of the audience. The SEC compliance checklist in Anthropic's Claude for Financial Advisors plugin, a snapshot as of July 2026, groups such figures under the term hypothetical performance.